**If I tell Claude "mark TC-156 as passed in RUN-12" with the TestDino plugin, it should just fire off the update immediately, shouldn't it? I gave it everything it needs.**

Not under the testdino-manual-runs skill's preferred flow. The skill tells Claude to call `list_run_test_cases` before changing any individual case in a manual run, so the cases in `RUN-12` get listed first.

After that comes `update_run_test_case`, the TestDino tool for case-level edits. It does three kinds of thing: it assigns a case, changes a case's result, or updates its elapsed time. Marking TC-156 as passed is a result change, while "assign TC-156 in RUN-12 to alice@example.com" is an assignment, and both are preceded by the listing call.